The editors of a cooking magazine keep a house style guide that an agent consults. Marguerite, the managing editor, wants to confirm that the agent can look at the guide but cannot change it.

The guide lives in a memory store attached to a deployment, which is a configured instance of an agent. The Anthropic Terraform provider (public beta) reports how it is mounted through the `anthropic_beta_deployment` data source. The attribute `resources.memory_store.access` is the access mode for the mounted store and has two possible values, `read_write` and `read_only`. The default is `read_write`, so a store attached without a mode does not meet her goal. She wants to see `read_only`, which mounts the store as a read-only filesystem.

```terraform
data "anthropic_beta_deployment" "copy" {
  deployment_id = var.deployment_id
}

output "store_access" {
  value = data.anthropic_beta_deployment.copy.resources[0].memory_store.access
}
```